**From token budgets to adaptive thinking: how C# code controls Claude's reasoning**

Claude models can think before they respond, and the Anthropic C# SDK exposes two styles of control over that thinking. Which one applies is settled by the model version.

The earlier style is a fixed budget. On models that predate Claude 4.6, a request enables thinking by setting `Thinking` to `new ThinkingConfigEnabled { BudgetTokens = N }`. Two limits bound the number: its minimum is 1024, and it must stay below `MaxTokens`. With `MaxTokens = 16000`, a budget of 8000 satisfies both, while 512 is too small and 16000 is not below the limit.

The later style is adaptive thinking, selected with `ThinkingConfigAdaptive`. Here the developer names no token count, and Claude determines dynamically when to think and how much. Adaptive thinking is recommended for Claude 4.6+ models, including Opus 4.6+, Sonnet 4.6+, and Fable and Mythos 5/5.1/5.2.

The status of the budget varies by model:

| Models | `ThinkingConfigEnabled` with `BudgetTokens` |
|---|---|
| Older than Claude 4.6 | The way to enable thinking |
| Opus 4.6, Sonnet 4.6 | Deprecated; use adaptive thinking |
| Opus 4.7+, Sonnet 5+, Fable / Mythos 5/5.1/5.2 | Removed; sending it returns a 400 |

A developer who once tuned depth by changing `BudgetTokens` needs a different control on Claude Opus 5.6, Claude Sonnet 5.6 and Claude Opus 5.5. That control is `OutputConfig.Effort`. Its default on these three models is `medium`, while Claude Opus 5 defaults to `high`. A request that leaves effort unset therefore runs at a different level after moving from Claude Opus 5 to Claude Opus 5.6.